**Design note: an internal page for Google-managed data controls**

*Purpose.* The page shows the key and bucket settings of a Google Cloud project that uses Claude on Google Cloud's Agent Platform, read from the Claude API.

*Input.* The form asks for the project number, not the project ID. It works only for projects that the organization has proved it owns. The endpoint is in beta, so the `anthropic-beta` header below is mandatory.

```bash
curl https://api.anthropic.com/v1/organizations/providers/google/projects/$PROJECT_NUMBER/data_controls \
    -H 'anthropic-version: 2026-10-21' \
    -H 'anthropic-beta: google-managed-data-controls-2026-09-01' \
    -H "Authorization: Bearer $ANTHROPIC_API_KEY"
```

*Layout.* A 200 response carries `cmek`, `project_number`, `storage`, `type` (`"google_managed_project_data_controls"`) and `updated_at`. The `cmek` key control and the `storage` bucket control each get a panel.

*Decision 1: disabled panels stay visible.* A control with `"type": "disabled"` may still list retired entries. The key panel shows `retired_keys` with the columns `expires_at`, `external_key_id` and `region`. The storage panel shows `retired_buckets` with `bucket_name`, `expires_at`, `project_number` and `region`.

*Decision 2: check names are an open list.* A storage region can report `failed_checks`, the verification checks that its bucket failed. The `check` field currently takes eleven values: `bucket_settings`, `deletion_policy`, `encryption`, `grant_mismatch`, `kms_key_refused`, `label_mismatch`, `lifecycle_rules`, `location_mismatch`, `probe_failed`, `project_not_verified` and `versioning`. Anthropic may add more, so the page prints unknown values as received.

*Decision 3: the role column allows blanks.* `role` has a value only when a check is about one of the accounts that Anthropic uses to reach the bucket, and it then names that account's kind of access: `ingest`, `maintenance`, `media_erasure`, `read` or `verify`. Every other check has `null`, shown as an empty cell. Anthropic may extend this list too.